A finance business partner supporting an engineering division has two questions about Claude Code. She wants to know whether people keep using it after the launch week, and she wants to see what it costs from one day to the next.

Activity Metrics, the productivity tracking built into Claude Code, has an insight for each question. Activity trends monitor daily active users and sessions, which shows adoption patterns. Spend tracking shows organization-wide and per-user spending with daily granularity. To check whether use has lasted, she follows the daily active users and session counts in activity trends. To check cost, she reads spend tracking at the organization level for the total and at the per-user level for the breakdown. Anthropic describes both insights in its guide "Scaling agentic coding across your organization."